When `claude --plugin-dir ./x` exits right away on a company machine, the organization's managed settings may be rejecting that flag. The `--plugin-dir` flag loads a session-only plugin into Claude Code, and administrators can block it for their fleet. The exit message identifies the responsible setting by name. That setting is `disableSideloadFlags`, and it takes effect when the managed policy contains `"disableSideloadFlags": true`.